# Briefing: the Papers with Code plugin for Claude

Papers with Code is a plugin in the Claude marketplace, listed at claude.com/marketplace/plugins/papers-with-code. It is built around research in artificial intelligence and machine learning (AI/ML), and it does its work through the public Papers with Code catalog. The listing carries an "Add to Claude" button.

**What it is for.** According to its listing, the plugin supports four kinds of activity:

- searching for AI/ML papers and reading them;
- finding related work and paper lineage;
- browsing tasks, methods, conferences and organizations;
- inspecting benchmark leaderboards.

**What it contains.** Two components appear under "What's included":

1. **Paperswithcode**, described with the phrase "Connects to paperswithcode.co".
2. **pwc-mcp**, described as providing Papers With Code MCP tools. MCP stands for Model Context Protocol.

**What the pwc-mcp tools cover.** The listing describes these tools as serving to search and read AI/ML papers, to discover recent and trending research, to find related work and paper lineage, and to browse tasks, methods, conferences and organizations. Discovery of recent and trending research is named in the pwc-mcp entry, while the plugin's headline description does not mention it.

**Names to keep apart.** The plugin and the catalog are both called Papers with Code. The component written as one word, Paperswithcode, is the one that connects to paperswithcode.co, and pwc-mcp is the one that supplies the MCP tools.